Internal traffic and customer traffic are treated differently on Claude Platform. If the Claude API calls are for your organization's own usage, there is no need to tie them to a separate customer record. If you offer Claude to outsiders through a product or service, whether as an app builder, a gateway, a router or a reseller, the feature designed for your situation is the user profile, which tells Anthropic which end customer a request belongs to.